**Our helper adds `"defer_loading": true` as a top-level key to any tool we want loaded on demand. We're about to add computer use. Will the helper cope?**

It needs a special case first. A top-level `defer_loading` is right for ordinary tool definitions on the Claude API, but it is wrong for two entries: the computer use toolset (`computer_toolset_20260801`) and the browser use toolset (`browser_toolset_20260801`). A request that sets the field at the entry level on either one is rejected.

These toolsets bundle several member tools, and `defer_loading` is set for each member inside the entry's `configs` object. The value also has to resolve the same way on every enabled member, because tool search defers and expands a toolset as a unit. Have the helper detect those two entries and write into `configs` instead.